**Why does custom metadata pass in JSON outputs but fail in a strict tool?**

*Odd one. My Zod schema with `.meta()` extras works through the TypeScript SDK helper for Claude JSON outputs. I sent the same thing as a strict tool and got a 400.*

The helper was cleaning it up for you. For JSON outputs, the Python and TypeScript SDK helpers move keywords that aren't part of JSON Schema into `description`. Strict tools (`strict: true`) and raw schemas get no such treatment: the nonstandard keywords stay in place, and the Claude API rejects most of them with a 400 error that names the keyword.

Remove those keywords yourself before sending a strict tool or a raw schema. Some structured outputs rules differ on Claude 5.5 and earlier models.